**The `state` field of `BetaSelfHostedWork`**

`state` reports the current state of a work item, a unit of work in a Claude API self-hosted environment that the beta API represents as a `BetaSelfHostedWork` object. The field accepts exactly five values:

- `"queued"`
- `"starting"`
- `"active"`
- `"stopping"`
- `"stopped"`

The Acknowledge Work endpoint moves an item from the first value in this list to the second.